**Which team spent what, and on what**

Three product teams at Priya's company share one Claude API organization, each in its own workspace. As finance analyst she has been splitting the bill in equal thirds, and the smallest team objects. Anthropic's Usage & Cost Admin API supports this kind of cost attribution by workspace. Its `cost_report` endpoint, called with an Admin API key (`sk-ant-admin...`), accepts a grouping parameter. Passing `"group_by[]": ["workspace_id", "description"]` breaks costs down by workspace and by cost description, so each result tells her whose workspace a charge belongs to and how the charge is described. The Python parameters below use `start_time` and `end_time`, two `datetime` values that bound the period:

```python
params = {
    "starting_at": start_time.strftime("%Y-%m-%dT%H:%M:%SZ"),
    "ending_at": end_time.strftime("%Y-%m-%dT%H:%M:%SZ"),
    "group_by[]": ["workspace_id", "description"],
}
```

The square brackets are part of the parameter name. Priority Tier costs do not appear in this endpoint.